The backend of a recipe app, written in Python, starts an agent whenever a user asks for a weekly meal plan. The developer wants each plan to cost around $1.25 at most and needs to know where that limit goes in the code.

In Claude Managed Agents (beta, header `managed-agents-2026-04-01`), the limit is a session budget, supplied through the optional `budget` field of the create call in the Python SDK:

```python
session = client.beta.sessions.create(
    agent=agent.id,
    environment_id=environment.id,
    budget={
        "type": "limit",
        "max_list_cost": {"amount": "125", "currency": "USD"},
    },
)
```

The object has two fields. `type` never varies: it is always `"limit"`. `max_list_cost` holds the cap itself, with the amount in US cents, so `"125"` means $1.25. Once the session's cost at public list prices reaches that figure, the platform stops issuing new model requests.